The Claude Skills Cookbook, the guide to Claude's Skills feature in the anthropics/claude-cookbooks repository, has three prerequisites. It needs Python 3.8 or higher. It needs an Anthropic API key, which can be obtained at console.anthropic.com. It also needs a notebook environment, and either Jupyter Notebook or JupyterLab is accepted.